Some subagents are worth keeping: one that independently verifies, one whose work reads far more than the main agent needs afterwards, or several doing parallel research across fresh contexts. That is the view of the README for Anthropic's single agent loop kit (anthropics/single-agent-loop-kit), a starter kit for moving multi-agent systems toward one loop. If a system's subagents earn their context in these ways, the kit is not needed, and according to the README the kit's own audit will tell the user that.